`enabled_events` names the event types that an organization webhook endpoint receives (Claude API, beta), and two mistakes in it lead to a `400`. A create request that lists no event types is rejected, with a message saying what's wrong. A list containing a type that organization webhook endpoints don't accept is rejected as well, and that message lists the accepted types. An empty list in an update behaves differently: the endpoint keeps the event types it had.